`zoom_video_sdk_def.h` in the Zoom Video SDK for Linux only forward-declares classes, according to the Zoom plugin's video-sdk/linux skill, so full definitions come from other headers. The user helper header defines `IZoomVideoSDKUser`, the audio send rawdata header holds the virtual audio classes, the video source helper header covers video source/sender, and the chat message header provides `IZoomVideoSDKChatMessage`. Because the forward declarations may change between SDK versions, the skill says to always verify which headers contain the full definitions.

```cpp
#include "zoom_video_sdk/helpers/zoom_video_sdk_user_helper_interface.h"    // IZoomVideoSDKUser full definition
#include "zoom_video_sdk/helpers/zoom_video_sdk_audio_send_rawdata_interface.h"  // Virtual audio classes
#include "zoom_video_sdk/helpers/zoom_video_sdk_video_source_helper_interface.h" // Video source/sender
#include "zoom_video_sdk/zoom_video_sdk_chat_message_interface.h"  // IZoomVideoSDKChatMessage
```